**What should I ask our GitHub admins to do before I add their repos to a Claude Tag Bundle?**

Ask them to make the GitHub organization a connected one, since each repository entry that you add must be in a connected organization. The requirements depend on the host:

- **github.com:** Claude's GitHub App is installed on the organization, and the organization is connected in claude.ai. You need both.
- **A GitHub Enterprise host that's set up in claude.ai:** that host's GitHub App is installed on the organization.

Two situations don't qualify on either host. A personal account doesn't count, and neither does an installation that's suspended. These conditions apply to Bundles in the Claude Tag API, which is in beta for Claude Enterprise organizations only.